Rafael's retail assistant is supposed to check an order's delivery date before opening a return. He has been writing prompt reminders about doing things in the right sequence and wants something sturdier.

In its step for folding a subagent into the main agent, Anthropic's single-agent-loop-kit advises putting preconditions inside the tool. If tool B needs tool A's result, B checks for it and returns a message the agent can act on, instead of relying on the agent to remember the order of operations. The kit's example of such a message is:

"No return was created. The order was delivered 52 days ago and the window is 30 days."

That reply states what did not happen and why. Rafael moves the check into the tool that creates returns, so the tool itself verifies the condition each time it is called and reports plainly when the condition is not met.